A data analyst finds the way Claude Code displays her tool results hard to scan. She would prefer her own layout, plus a button she can press to trigger a follow-up step.

Mods cover both wishes. A mod is a small TypeScript function that changes how Claude Code works, and it can edit or replace part of the interface that Claude Code draws, such as a tool result or a question from Claude. A mod can also add buttons and inputs. Other mods can respond when she presses them, so one mod can draw her button and another can react to it.

She also picks where the change appears. As of the launch on October 1, 2026, Anthropic said a mod could target the terminal, the desktop app, or both.